**Q: On our Claude Code self-hosted runner, I'm seeing a checkout folder name ending in `-2`. Where does that suffix come from?**

It comes from a change to `CLAUDE_RUNNER_CHECKOUT_PATH` in Claude Code 2.1.319 (November 6, 2026). The self-hosted runner was changed so that each repository in a session gets its own folder.

When a folder name is already taken in the session, the runner adds a number at the end: `-2`, then `-3`, and so on. If three repositories in one session would all land in a folder named `tools`, the later ones become `tools-2` and `tools-3`. Any script that assumes a fixed checkout folder name should allow for these suffixes when a session includes several repositories.